The nf-core/atacseq reference is a page in the nextflow-development skill of the bio-research plugin, which is published in the GitHub repository anthropics/knowledge-work-plugins. It covers version 2.1.2 of the nf-core/atacseq pipeline and points to the official documentation at https://nf-co.re/atacseq/2.1.2/. The page carries a note about upgrades: when moving to a new version, check the pipeline's releases page at https://github.com/nf-core/atacseq/releases for breaking changes, and update the version number written in the commands.